**As far as I know, `ant apply` only handles agent definitions, so our scheduled jobs have to stay outside version control. Right?**

That's mistaken. Scheduled deployments, part of Claude Managed Agents, are configured through deployment fields, and deployments are among the resource types that `ant apply` (CLI 1.30.0 or later) declares as files. The others are agents, environments, skills, memory stores and vaults. You describe the deployment in a file, run `ant apply`, approve the plan, and commit the `claude-lock.json` lockfile that records resource IDs.

Watch the lockfile in CI. If a run's lockfile never reaches your default branch, the next run creates the new resources again, scheduled deployments included. If the first run also updated a resource, the next run refuses to apply instead.